Months ago Yuki, a QA engineer, set up her bug tracker directly in Claude Code on her laptop. Now she wants it on her claude.ai account instead, so she adds the same address from the terminal and notices a line containing `MCP server has the same address`.

She ran `claude mcp add --web`, which adds a remote MCP (Model Context Protocol) server to claude.ai as a connector and leaves the Claude Code configuration unchanged. Her older entry for the tracker is therefore still in place.

The command continues after this message, so Yuki can finish connecting on claude.ai. Interactive Claude Code sessions, however, keep using the server in her Claude Code configuration. To have them use the connector, she either removes that configured server or turns it off.